**Change request: HTTPS for the sign-in issuer, with reviewer questions**

*System:* self-hosted Claude Managed Agents, currently on 0.16.0.

*Reason for the change:* The issuer entry for our identity provider has an `issuer_url` starting with `http://`. For upgrades from 0.17.0 or earlier, the new release doesn't start until the provider uses HTTPS. We don't use the quickstart's mock sign-in provider, so its exemption doesn't help us.

**Reviewer: Can we rename the entry while we're editing it?**
No. The server stores ownership as the entry's `name` plus the caller's subject, meaning the ID that `subject_claim` picks. The provider, the `name` and the subjects all stay as they are. Otherwise people can lose their resources or gain another person's.

**Reviewer: What would make us abort?**
The first step compares each caller's subject at the HTTPS address with the current one. Any mismatch halts the change, and we turn to the documentation in the new archive.

**Reviewer: What gets edited outside the server?**
Every rule that matches the issuer's URL receives the HTTPS URL, and that work comes before the switch. The list covers our authorization service's rules and grants, `actor_iss` rules on agent tokens, rules on headers populated with `from: creator_issuer`, and `principal.issuer` rules in short-lived token callbacks. Deny rules need the closest look, because a missed one quietly stops taking effect.

**Reviewer: Why not update the provider tonight and the server tomorrow?**
The server would refuse all of that provider's tokens in between. The provider's `iss` claim and the running release's `issuer_url` change together.

**Reviewer: Is anything left afterward?**
One step remains: set the same `issuer_url` in the new release's settings.